The `/tabular-review` skill in Anthropic's corporate-legal plugin states several limits on itself. It does not replace reading the documents; it tells the reviewer where to look. It does not pretend a paraphrase is a quote, since it regards the evidence trail as the whole point. It does not silently skip documents either: every document the user pointed at gets a row, and a document that couldn't be read gets a row of `needs_review` with a note.